Confirming that a session begins from a working tree rather than a broken handoff takes one run of the project's smoke test (or `npm run build` / `npm test`). Before that run, `git log --oneline -10` reveals what was just committed. Both steps follow the reading of `PROGRESS.md`, the previous session's handoff note. This sequence is prescribed for a long-running Claude Code agent by the example CLAUDE.md in Anthropic's GitHub repository anthropics/cwc-long-running-agents.